**One capability, two places to switch it on**

Where you enable mid-task advice from a stronger Claude model depends on the product. Code that sends Messages API requests puts an `advisor_20260301` tool into `tools`. An agent in Claude Managed Agents uses a setting instead, `advisor`, inside its `multiagent` block, and that route comes without the `max_uses` and `max_tokens` options. Both are ways of using the advisor tool, which is in beta and lets an executor model consult an advisor model.